Dynamic Client Registration in the Model Context Protocol (MCP), deprecated as of protocol version `2026-07-28`, permits a retry after a rejected request. The client MAY register again with an adjusted `application_type`, the parameter that declares the application as `"native"` or `"web"`. It MAY instead retry with redirect URIs that conform to the authorization server's requirements for the given application type. Retrying is optional, and the client SHOULD surface a meaningful error to the user or developer on rejection.